**Same command, two deployments: listing and ending workflow runs**

On self-hosted Claude Managed Agents, a workflow run is the background execution of a script that an agent wrote to start many agents (dynamic workflows, beta). Operators manage runs with `cma-server sched -config /etc/cma-server/config.yaml`. Kubernetes and Docker Compose differ only in how that command is reached.

**Kubernetes** executes the binary in the server's deployment:

```bash
kubectl -n cma-server exec deployment/cma-server -- /usr/local/bin/cma-server sched -config /etc/cma-server/config.yaml runs
```

If the server values file sets `earlierNames: true`, the command needs the earlier object names instead.

**Docker Compose** picks a binary by CPU architecture, mapping `x86_64` to `linux_amd64` and `aarch64` to `linux_arm64`. Run it from the directory that holds `docker-compose.yml`:

```bash
docker compose exec cma-server sh -ec '
  case "$(uname -m)" in x86_64) plat=linux_amd64 ;; aarch64) plat=linux_arm64 ;; esac
  exec "/opt/cma-server/bin/$plat/cma-server" sched -config /etc/cma-server/config.yaml runs'
```

In both forms the final word selects the action:

- `runs` lists the open runs, which gives you the session ID and run ID.
- `end-run <session-id> <run-id>` ends a single run.
- `end-run <session-id> --all` ends every run of that session.

List first, then repeat the command with an `end-run` form where `runs` stood. Ending is final, since an ended run can't be resumed.

On either platform, `end-run` leaves the session's agent free to start another run. Archiving the session is what prevents that, and any files you need should be saved before you archive it.